A prompt or a denial can still appear in a Claude Code session that was launched to skip permission checks. By default, the actions that no mode auto-approves get one or the other even under `bypassPermissions`, and the PowerShell Remove-Item denies remain in force there too. Exceptions exist for deletions. Some removals inside inline scripts may be approved by the sandbox's auto-allow mode, and the prompt for dangerous `rm` commands is one you're able to switch off.